Five years of statements from a family-owned distributor sit in front of a private equity associate, and they do not line up: a line called one thing in an early year has a different name later, and a large one-off expense distorts one period. The datapack-builder skill in the investment-banking plugin of Anthropic's financial-services repository addresses this in Step 2.1 of its normalization phase, where Claude is told to normalize the accounting presentation. Claude uses consistent line item names across all years, standardizes how revenue recognition is treated, and identifies and documents one-time charges. If needed, it creates an "Adjusted EBITDA" reconciliation, which bridges reported earnings before interest, taxes, depreciation and amortization to an adjusted figure. It also notes any accounting policy changes. The result feeds the Excel data pack that the skill builds for investment committee review.